A lesson plan, its student materials and its observation template have to agree with each other however they are produced. The `k12-lesson-plan-creation` skill in anthropics/k12-teacher-skills, an Anthropic repository on GitHub, handles this by having Claude settle the content before creating any document. At Step 5a, on all output paths, Claude records which documents the package holds, each task, support, answer space, vocabulary item, look-for and teacher note, and the precise text of whatever is shown in two or more documents. That record is the file `lesson.json`, the lesson's common baseline.